**Q: So I wanted to try the Managed Agents MCP server over HTTP before deploying it. It starts fine locally, but as soon as I put ngrok in front of it I get a 421. What did I miss?**

The tunnel's hostname needs to be in `ALLOWED_HOSTS`. In the `managed-agents/mcp-server-typescript` quickstart from Anthropic's claude-quickstarts repository, this command starts the HTTP transport locally:

```bash
bun run http   # http://127.0.0.1:3000/mcp
```

The server answers 421 to any `Host` header it was not told about. To test through a tunnel such as ngrok or cloudflared, add that tunnel's hostname to `ALLOWED_HOSTS` so the server accepts those requests.